Structure & Identity is the Claude Enterprise rollout decision about organizations and groups. It involves the administrator holding the Owner role, the people who run the company's identity provider (IdP), and the people who know what the directory can express, such as IT operations. Okta, Microsoft Entra ID and Google Workspace are examples of an IdP. What these participants need from the Owner is the proposed group structure, together with the directory groups it relies on.